# Reference card: IDs and lookups in Claude Tag Terraform code

Several kinds of identifier appear in a Claude Tag configuration for the Anthropic Terraform provider. The underlying Claude Tag API is a beta for Claude Enterprise organizations only.

| Identifier | Where it goes |
| --- | --- |
| Claude Enterprise organization ID | `organization_id` in the provider block |
| Slack's own workspace and channel IDs | `slack` on the `anthropic_beta_claude_tag_slack_channel` resource |
| `slws_` Claude Tag ID | `id` on the `anthropic_beta_claude_tag_slack_workspace` resource |

**Organization ID.** The **Settings > Account** page in claude.ai displays it as **Organization ID** while the organization is active. Pair it with an Enterprise Admin API key from the same organization. With a key from another organization, the organization pin halts the provider.

**Translating Slack IDs.** The workspace resource wants a Claude Tag ID, while you may know only Slack's. The data sources for one channel or one workspace accept `find_one_by`, which resolves Slack's own IDs to the `slch_` or `slws_` ID. Those two data sources also take `include_inherited = true`, which switches the result from stored settings to the ones that apply after inheritance.

**Data sources by object.**

| Object | One | Many |
| --- | --- | --- |
| Channel | `anthropic_beta_claude_tag_slack_channel` | `anthropic_beta_claude_tag_slack_channels` (set up in a workspace) |
| Workspace | `anthropic_beta_claude_tag_slack_workspace` | `anthropic_beta_claude_tag_slack_workspaces` (your workspaces that are set up) |
| Bundle | `anthropic_beta_claude_tag_bundle` | `anthropic_beta_claude_tag_bundles` (your organization's) |
| Bundle target | `anthropic_beta_claude_tag_bundle_target` | `anthropic_beta_claude_tag_bundle_targets` (one Bundle's) |

A Bundle target is the attachment of a Bundle to a channel or workspace.

**A name to avoid.** The `anthropic_workspace` resource isn't part of Claude Tag. The workspace that it manages is a Claude Platform workspace, not a Slack one.